Once research on a drug's competitors has been gathered, it has to be arranged into a readable competitive map, and the arrangement should follow the way the disease is treated. Competitors can be ordered along lines of therapy, grouped by patient segment or sorted by mechanism class. Choosing among these three frameworks and writing the map is the work of Phase 3, the synthesis phase, of asset-comps, a workflow found in the `anthropics/life-sciences` repository on GitHub.